A hobbyist genealogist who knows some Python opens a fresh notebook to build a graph of family connections, and his first import fails because nothing is installed. The setup in the Claude Cookbook guide "Knowledge graph construction with Claude" installs six packages in one line:

```python
%pip install anthropic requests networkx matplotlib python-dotenv pydantic
```

It then calls `load_dotenv()` and creates the client from the Anthropic Python SDK:

```python
import anthropic
from dotenv import load_dotenv

load_dotenv()
client = anthropic.Anthropic()
```

The guide uses `requests` to fetch its sample text and `pydantic` to define the schemas that Claude's replies must match. The `client` object makes every later call, such as `client.messages.parse()` for extracting entities and relations with `claude-haiku-5-5`.